Create Action URL, the Claude API endpoint that makes a Verification Portal link for a user profile's end customer, is reached on Google Cloud (Anthropic managed) through `claude.googleapis.com`. The JSON body and the `Content-Type` and `anthropic-version` headers match those sent to `api.anthropic.com`.

```bash
curl https://claude.googleapis.com/v1/projects/$ANTHROPIC_GOOGLE_CLOUD_PROJECT/locations/global/claudeOrganization/invoke/v1/user_profiles/$USER_PROFILE_ID/action_urls \
    -H 'Content-Type: application/json' \
    -H 'anthropic-version: 2026-10-21' \
    -H "Authorization: Bearer $(gcloud auth application-default print-access-token)" \
    -d '{
          "action": {
            "type": "enroll_end_user"
          }
        }'
```